# Questions and Answers: Grounding and Sources in Claude for Legal Teams

**Why do legal customers stress whether an answer can be traced?**

One customer quoted on Anthropic's Claude for legal teams page gave a direct reason: "in litigation, an authoritative-sounding hallucination is worse than no answer." For that reason it evaluates every model against 24+ legal-specific scorers, including citation accuracy, ungrounded case quotes, memory leakage and refusal correctness. The customer did not name a model version, but it said Claude wins its internal bake-offs every time on the metrics that matter for legal work, particularly grounding and citation faithfulness.

**How does Thomson Reuters define trusted AI?**

Thomson Reuters said that in professional settings it means AI "grounded in authoritative content, validated for accuracy, and built with security at its core." The company said it is leading on this through its work with Anthropic.

**How can a lawyer check Claude's account of upcoming regulation?**

Legal artifacts are Claude's ready-made, editable templates, and the one for regulatory tracking links every development to its official source. The user starts by describing what the company does and where it operates. Claude then arranges upcoming laws and regulations on a timeline grouped by topic and scores each one for its impact on the business.

**What about a question that spans several countries or states?**

The jurisdiction-comparison artifact covers that case. After the user names the question and the places that matter, Claude answers for each one in a single table and marks the answer as yes, no or conditional. Every cell carries a link to the law it relies on.